**`server.createSession(transport)` in the Kotlin MCP weather server**

`server.createSession(transport)` starts a session for a Model Context Protocol (MCP) server built with the Kotlin SDK. Here `server` is the `Server` instance and `transport` is a `StdioServerTransport`. The weather tutorial calls it inside `runBlocking` and then waits on a `Job` that the `session.onClose` callback completes, so the server runs until the session closes:

```kotlin
runBlocking {
    val session = server.createSession(transport)
    val done = Job()
    session.onClose {
        done.complete()
    }
    done.join()
}
```